Getting calls from Google Calendar into Salesforce does not have to begin with an IT ticket, an API setup or a configured integration. If both applications are logged in within Chrome, Claude can move between them using those same sessions, reading meetings on one side and creating activity records on the other. The capability behind this is browser use, and the product that provides it is Claude in Chrome, open to users on any paid plan.